The backend team at an online bookstore gives its Claude API keys limited lifetimes and tracks the end dates in a spreadsheet. The sheet drifts out of date, and the team worries that the recommendation feature will break one morning without warning.

Key expiration on Claude Platform, available since July 8, 2026, for API keys and Admin API keys, provides two better signals. First, Anthropic sends an email ahead of expiration for any key whose lifetime is 7 days or longer. That email goes to the person who created the key, and shorter-lived keys fall outside this rule. Second, the Admin API exposes the dates programmatically: List API Keys reports each key's expiration in the `expires_at` field. A scheduled job can read `expires_at` and post upcoming expirations to the whole team, replacing the spreadsheet.